**Q: Agent SDK, have a store object, where does it go?**

It goes in the options of the query. A session store is an object that the Claude Agent SDK mirrors transcripts into, and you attach it to each `query()` call that should use it. The TypeScript option is named `sessionStore`. In Python, the field on `ClaudeAgentOptions` is `session_store`.

```typescript
import { query, InMemorySessionStore } from "@anthropic-ai/claude-agent-sdk";

const store = new InMemorySessionStore();

for await (const message of query({
  prompt: "List the TypeScript files under src/",
  options: { sessionStore: store },
})) {
  // handle messages
}
```

```python
store = InMemorySessionStore()

async for message in query(
    prompt="List the Python files under src/",
    options=ClaudeAgentOptions(session_store=store),
):
    ...
```

Both snippets use `InMemorySessionStore`, which ships for development and testing. Your own `SessionStore` adapter is attached through the same option.